**Create Skill (`POST /v1/skills`) in the Claude API**

Create Skill is the Claude API endpoint reached with a `POST` request to `/v1/skills`. It takes files uploaded by the caller, which must include a SKILL.md file, and creates a new Skill from them. A successful call returns a Skill object, the API's record of the new Skill, with fields such as `id`, `display_name`, `latest_version_id` and `source`. On the Claude API the full address is `https://api.anthropic.com/v1/skills`.